**To normalize Claude citation ranges, I subtract 1 from every start value so that everything is zero-based. Sound right?**

That adjustment is wrong for two of the three location types. In Claude API citations, character indices (`char_location`, for plain text) and block indices (`content_block_location`, for custom content that you split into blocks) already count from 0. Only the page numbers in `page_location`, used for PDFs, count from 1.

What all three share is an exclusive end: the end value marks the first position after the cited span. A passage on page 5 of a PDF arrives as `start_page_number: 5` and `end_page_number: 6`, and the first custom block arrives as `start_block_index: 0` and `end_block_index: 1`. If your page array is zero-based, subtract 1 from both page values and leave the character and block values unchanged.